# Code review: CORS headers for a Claude for M365 collector endpoint

**Change under review.** A team is exposing a custom OpenTelemetry collector endpoint to receive telemetry from Claude for M365 (Claude for Excel, PowerPoint, Word and Outlook). The export is configured with an `Authorization` header that holds the backend's credential. The endpoint answers the `OPTIONS` preflight with these headers, and its `POST` response has no CORS headers:

```http
Access-Control-Allow-Origin: https://pivot.claude.ai
Access-Control-Allow-Headers: Content-Type
```

**Comment 1: the origin is correct.** The add-in exports from each user's browser. Its taskpane at `https://pivot.claude.ai` posts directly to this endpoint, which makes each export cross-origin and makes CORS support mandatory.

**Comment 2: the allowed headers are incomplete.** `Access-Control-Allow-Headers` must cover `Content-Type` and also every header configured for the export. With `Authorization` configured, the preflight answer needs to be:

```http
Access-Control-Allow-Origin: https://pivot.claude.ai
Access-Control-Allow-Headers: Content-Type, Authorization
```

**Comment 3: the `POST` response needs a header too.** Answering the preflight is not sufficient. Return the same origin header on the `POST` response:

```http
Access-Control-Allow-Origin: https://pivot.claude.ai
```

**Comment 4: move the credential.** Export headers are delivered to every signed-in user's browser, and the backend credential would travel with them. Point the endpoint at an OpenTelemetry Collector that we run, set up the `cors` block on its OTLP HTTP receiver, and let it forward to the backend. That collector then performs the authenticated call, and the export headers need no credential. If `Authorization` is dropped and no other export header is configured, covering `Content-Type` alone satisfies the preflight requirement for headers.